A birdwatching journal turns members' rambling field notes into sighting records, and it also lets Claude call a "look up species" tool. A new contributor asks what remains on the platform after each call.

The journal uses Claude structured outputs, where a JSON schema sent with the request fixes the shape of the reply. For zero data retention (ZDR), this feature has qualified eligibility. The field notes in the prompt are not stored, and neither are Claude's outputs. The JSON schema alone is cached, for up to 24 hours counted from its last use. Restrictions apply to Covered Models.

The species tool follows the same terms if it is marked `strict: true`. That setting is strict tool use, and it runs through the same grammar pipeline as structured outputs.